**Troubleshooting: 403 `requires data sharing` from Claude Opus 5.6 on Google Cloud (Google managed)**

**Symptom.** A request to `claude-opus-5-6` through Claude Models on Google Cloud (Google managed) returns status 403, and the error text includes `requires data sharing`.

**Cause.** Claude Opus 5.6 is a Covered Model, a group of models that require 30-day data retention unless you qualify to use them with zero data retention. For Claude Opus 5.6, turning on data sharing is how a project meets the requirement, and requests are refused until then. Only projects approved for zero data retention on this model skip the check. Your account team can tell you whether you qualify.

**Checks, in order.**

- *Is the addendum accepted?* The project must consent to the Advanced AI Safety Addendum in Model Garden.
- *Is the model enabled?* The usual route is the **Enable** button on the Claude Opus 5.6 model card, followed by the questions and the terms. Under a private offer, you accept in Cloud Marketplace and call the `enableModel` API for the model's location.
- *Was this location configured?* The `setPublisherModelConfig` request is sent per location. If you call both `global` and `us`, each needs a request that sets `publisherModelConfig.dataSharingEnabledProvider` to `ANTHROPIC` and `updateMask` to `dataSharingEnabledProvider`. Leaving out the mask replaces other model settings such as logging.
- *Does VPC Service Controls protect the project?* Its default is to block data sharing. A support case with Google Cloud is the way to get it allowed.

**Other Covered Models.** These steps are for Claude Opus 5.6. For a different Covered Model, open its page from Google Cloud's "Anthropic's Claude on Google Cloud models" list and follow the enablement steps there.